# Support thread: three questions about chat tags

A developer at a Claude Enterprise organization is building a spend report from the Compliance API and writes to a colleague who has used it.

**Developer:** Where do I read the cost code that people put on their claude.ai chats?

**Colleague:** In `tags`, which both List chats and Get chat messages return. It maps each key to its current value, like `{"cost_code": "CC-4410"}`. Users set tags on chats that aren't in a project, and only in organizations eligible for the feature. Local and remote sessions can be tagged too.

**Developer:** Many chats come back with `{}`. Can I report those as untagged?

**Colleague:** Not without checking. A chat inside a project returns `{}`, a deleted chat with `deleted_at` set returns `{}`, and so does a chat in an ineligible organization. For project chats you won't get the project's tags there, and the chat's own tags return once it leaves the project. You never need to handle `null`.

**Developer:** One List chats page gave me a 503 and no chats at all. Shouldn't the bad chat just have empty tags?

**Colleague:** No. When the API can't read a chat's tags, the request fails with 503, and on List chats a single such chat takes down the entire page. Retry that request with backoff.

**Developer:** Last one. The Activity Feed's `claude_chat_tags_updated` activity gave me an ID starting with `tkey_`. Which tag is that?

**Colleague:** It identifies a tag key that changed. Get the tag key by its ID to see the text. That lookup needs an Enterprise Admin API key with the `read:project_tags` scope.